`tunnel-setup` is the Kubernetes Secret that stores a Claude Enterprise MCP tunnel's setup token. If you stored one for the install, delete it before the token is revoked. Deleting the Secret doesn't revoke the token. The install's `certificates.setupTokenSecret` value stays in place, because later upgrades and syncs work without the Secret.

```bash
kubectl -n mcp-tunnel delete secret tunnel-setup
```